A junior developer asks Claude Code for one small addition to her project, then watches it open files for a while. She wonders whether it misunderstood, since she expected mostly edits.

That mix of activity matches an example in the Claude Academy course "Claude with Amazon Bedrock". There, Claude Code was asked to add a test for a corner case of `document_path_to_markdown`. It made four tool calls:

- two to read existing files
- one to update a file
- one to run tests

Three of those four calls purely gathered information from the environment. A single call, the file update, modified anything. Claude Code worked to understand the existing codebase before making its change, a pattern known as "observe first, then act." The reading she sees is therefore part of how the agent does the job, and her edit is likely to be a small share of the calls.